Two screens, two answers. A wedding photographer's ad dashboard shows more results than her customer database has inquiries from those ads, and she suspects one system is broken.

According to the gotchas file for the growth-pulse skill in Anthropic's small-business plugin (anthropics/knowledge-work-plugins), disagreement between an ad platform's conversion count and the CRM's lead count is normal, because the two use different attribution windows and different definitions. Picking whichever is flattering misleads. Claude is told to report both numbers, name the gap, and say which one was used and why. The file's good example:

```
The ad platform reports 60 conversions; the CRM received 41 leads with it as the source.
The 19-lead gap is normal attribution difference. Using the CRM number, since
that's what your team actually worked.
```

Its bad example reports 60 alone because it is bigger and came from the ad platform.